`sandbox.network.allowedDomains` accepts plain domains, wildcards, and port-limited hosts in one array. In the Claude Code `settings.json` below, `github.com` has no port, so sandboxed commands are pre-allowed to reach it on every port. The entry `*.npmjs.org` covers every npm subdomain, and `api.example.com:443` pre-allows that one API host on port 443 only.

```json
{
  "sandbox": {
    "network": {
      "allowedDomains": ["github.com", "*.npmjs.org", "api.example.com:443"]
    }
  }
}
```